The Messages API lets developers prompt Claude models directly, and it is supported on Google Cloud in both variants of the offering. These are Claude Models on Google Cloud (Anthropic managed) and Claude Models on Google Cloud (Google managed). In each variant, the API has the status "Available" for all models.